To get plugins onto every device in a fleet that runs Claude Desktop on third-party inference, an administrator delivers the bundles through MDM together with the configuration profile. Their destination on each machine is the org-plugins directory, and they become available at the app's next launch. This step, deploying organization plugins, is optional and is needed only by organizations that distribute such plugins.